Adobe CX Enterprise Coworker, a plugin for marketers and business practitioners working across Adobe CX Enterprise, is presented in the Claude marketplace as having been built with enterprise governance and context. The same listing says that the plugin delivers trusted assistance at scale. Both statements are the listing's claims about the product.